**Filling a "Who did it" column**

A developer building an activity table always reads an email address for the person responsible, and many cells come out empty. In Claude Compliance API records from `GET /v1/compliance/activities`, such as `abuse_decision_received`, the `actor` object varies, and its own `type` says who acted and which identifier to read:

| `actor.type` | Identifier |
|---|---|
| `api_actor` | `api_key_id` |
| `user_actor` | `user_id` and `email_address` |
| `admin_api_key_actor` | `admin_api_key_id` |
| `service_account_actor` | `service_account_id` |
| `unauthenticated_user_actor` | `unauthenticated_email_address` (optional, may be null) |

His code should switch on the actor's `type` and display the matching field. All five of these types also include `ip_address` and `user_agent`, so those two columns can be filled the same way for each. Other actor types exist with different fields.